Seeing PR Steward, Claude Code's pull request fixer, still respond to pushes and comments after a repository has used up its budget for the month is expected. It waits for a quiet period on each pull request before pausing there, so the total can go over. If it runs in a self-hosted environment, it stops where it would otherwise pause, spend can still go over first, and restarting takes someone with write access. The setting behind this behavior is the repository's monthly spend limit.